**Q: First request to my new MCP webhook endpoint is some "challenge" thing. How do I answer it?**

Echo the nonce back. This is the verification handshake of the MCP Events extension (SEP-3415, 2026-10-05). Before it activates delivery to an unverified `(principal, url)` pair, meaning the authorized caller and the callback URL, the server POSTs a control envelope that is signed and has the same headers as any delivery:

```json
{"type":"verification","challenge":"<nonce>"}
```

The nonce is single-use and short-lived. Verify the signature, then reply with a `2xx` status and this body:

```json
{"challenge":"<nonce>"}
```

The server compares the values in constant time and activates delivery only on a match. A reachable endpoint that fails to echo the nonce causes a `CallbackEndpointError` with `data.reason: "challenge_failed"`.